How can a developer tell whether an older integration is behind on its Claude API version? Because versions are named by date, a look at the `anthropic-version` header value answers it. An application that sends `2023-01-01` is on the initial release, and one that sends `2023-06-01` is on the version that followed. Anthropic advises using the latest one wherever that is possible, and the newest date in the history is `2026-10-21`.